**Shape of the Admin API list-members response**

*What JSON comes back from `GET /v1/organizations/users` on Claude Enterprise? I'm writing a parser without the SDK.*

Members sit in a `data` array. Each object has `type` (the string `"user"`), `id`, `email`, `name`, `role` and `added_at`. Next to `data`, three top-level fields support paging: `has_more`, `first_id` and `last_id`. A response with a single member looks like this:

```json
{
  "data": [
    {
      "type": "user",
      "id": "user_01AbCdEfGhIjKlMnOpQrSt",
      "email": "jane@example.com",
      "name": "Jane Smith",
      "role": "user",
      "added_at": "2026-06-12T09:14:03Z"
    }
  ],
  "has_more": false,
  "first_id": "user_01AbCdEfGhIjKlMnOpQrSt",
  "last_id": "user_01AbCdEfGhIjKlMnOpQrSt"
}
```

Note that `type` and `role` both read `"user"` here. They are separate fields: `role` holds the member's organization role, which for Jane is the standard-member role.